RAG w/ CoT, the prompt that pairs retrieved example tickets with chain-of-thought (step-by-step) reasoning, was tested with the Promptfoo evaluation toolkit in the Claude Cookbook guide "Classification with Claude." In that run, recorded on the older `claude-haiku-4-5` model over 68 tickets, it scored 95.59% at temperatures 0.0, 0.2 and 0.8, and 94.12% at 0.4 and 0.6. The guide reads this as suggesting that chain-of-thought reasoning stabilizes outputs regardless of sampling randomness. Current Claude models do not accept `temperature`, so the comparison applies only to that recorded run.